People who built the `docker/` or `docker-memory/` self-hosted sandbox demo from anthropics/claude-quickstarts with the earlier `agents/setup.sh` have two choices, because `ant apply` cannot take over what that script created. They can archive the old resources in the Console, run `ant apply .` from scratch and mint a key for the new environment. Or they can carry on as before and take the agent and store IDs for `sessions create` from `.env`. Carrying on works, with the same environment and key, because `start.sh` continues to respect `CLAUDE_ENVIRONMENT_ID`.